A failing verdict on a cheap model-and-effort combination is valid only for the prompt it was measured with. After the prompt of a Claude-powered app has been cleaned up, a combination rejected earlier may now pass the eval. The cost-reduction search handles this by testing a single cheaper neighbor again: the same model at the next lower effort, or the next model tier down at the effort level that passed. That test is Step 4, the down-left re-probe.